**Q: I keep seeing Cox Automotive listed as a Claude customer. What do they use it for?**

Cox Automotive uses Claude in Amazon Bedrock to generate tailored content across its portfolio of software solutions. Anthropic's customer case study, which calls Cox Automotive the world's largest automotive services and technology provider, says the content helps dealers and consumers save time in three areas: marketing, vehicle merchandising and routine communications. The work shows up in three products. VinSolutions CRM drafts personalized emails and texts from dealers to consumers, Autotrader Private Seller Exchange writes used vehicle listing descriptions, and Dealer.com managed services produces blog posts and landing pages for dealer websites.